If a Claude Enterprise team compares its exported cloud sessions with the Claude Code scheduled work that users set up, it can find many runs unaccounted for. The cause is a coverage limit of the Compliance API's remote session list, which does not return the majority of runs from Claude Code cloud scheduled tasks. Seeing one such run in the results does not contradict this, since a run tied to a project in the new projects experience may still be listed.